A small lender's only IT generalist, Yuki, has been asked to connect Claude to the company's nCino Mortgage system so that administrators can manage users by chatting. Her project queue is full, and she needs to know whether she will have to write and maintain the glue between the two herself.

According to its listing in the Claude marketplace, nCino Mortgage Admin MCP "connects with no custom integration code." The listing ties this to the plugin's foundation: it is built on the open Model Context Protocol. The plugin comes with its own set of named tools, such as `ncino_mortgage_create_loan_officer` and `ncino_mortgage_get_organization`. Going by the listing's claim, Yuki does not need to schedule custom integration work for the connection. The marketplace page offers an "Add to Claude" link.